**Our config file has model strings with an `@` in them, left from the Google managed setup. Which ones need editing for Anthropic managed, and how?**

Edit the IDs of models earlier than Claude 4.6. When you migrate from Claude Models on Google Cloud (Google managed) to Claude Models on Google Cloud (Anthropic managed), the `@` before the snapshot date in those IDs becomes a hyphen:

```text
Google managed:     claude-haiku-4-5@20251001
Anthropic managed:  claude-haiku-4-5-20251001
```

The model name and the date stay the same, and only the separator changes. Searching your config for `@` finds the candidates. Confirm each result against the API model IDs listed for the Anthropic managed offering.